**The `/v2` in the Anthropic Go SDK module path**

`/v2` is part of the module path used to get the Anthropic Go SDK for OpenTelemetry tracing, placed between `anthropic-sdk-go` and `@latest`. The first command below installs or upgrades the SDK. The second applies only when the Go application doesn't use the OpenTelemetry SDK yet; it adds that SDK plus `stdouttrace`, the console exporter that prints spans.

```bash
go get github.com/anthropics/anthropic-sdk-go/v2@latest
go get go.opentelemetry.io/otel/sdk go.opentelemetry.io/otel/exporters/stdout/stdouttrace
```